**Does a `null` reason mean the Safety Case response was lost?**

*Q: Our Safety Case file now shows `closed`, but `status.reason` is `null`. My understanding is that this means Anthropic never saw our response. Correct?*

That conclusion doesn't follow. In Enterprise Frontier Safeguards (beta), the file for a closed Safety Case, which is Anthropic's request to investigate a set of messages, can carry a `null` in `status.reason` even though Anthropic has your response. The `null` neither confirms receipt nor proves a miss. Confirmation in the file comes from `status.reason.type` being `responded`.

Uploading another response file won't settle the question, since Anthropic ignores responses written after closure. If you're on Claude Platform, read the same case through the Safety Cases API, which always supplies a reason.